The client-intake skill in the legal-clinic plugin of Anthropic's claude-for-legal repository, run as `/legal-clinic:client-intake`, keeps a separate set of intake questions for each practice area. Each set is stored at this path, with the practice area in place of `[area]`:

```
references/intake-templates/[area].md
```

The plugin's cold-start setup fills these files from the intake form or forms supplied by the clinic's supervising professor. When the professor supplies no form, the skill falls back on the default question sets it defines itself.